On Google Kubernetes Engine (GKE) with Workload Identity, the `format=full` query parameter does more than add `email` to the Google identity token fetched from the metadata server. The token also gains three claims under the `google.compute_engine` prefix:

- `google.compute_engine.project_id`
- `google.compute_engine.zone`
- `google.compute_engine.instance_name`

In Claude API Workload Identity Federation, these claims can be referenced in an Anthropic federation rule's `condition` matcher to scope access to a specific cluster or node pool.